To search a data & AI observability platform from Claude, or to inspect a table and its queries, the relevant tool names are `search`, `getTable`, `getQueriesForTable` and `getQueryData`. The first is named for searching, the second for getting a table, the third for getting a table's queries, and the last for getting query data. They come from the Monte Carlo MCP (Model Context Protocol) server in the Claude marketplace.